Four steps of contact research drop out when a person exists only in Common Room's Prospector data: fetching contact properties, reading Spark (background, influence signals and persona), assessing account context and picking conversation angles. Prospector has no activity, scores or Spark to feed them. The Common Room plugin's contact-research skill numbers these as Steps 2–5 and, for such a person, has Claude skip them and deliver a "Not in Common Room" output.